Two generations of test scripts have piled up behind a travel itinerary planner that runs on Claude. The older one labels each test case with `id` in `results.jsonl`, and the newer one uses `case_id`. The maintainer has started a cleanup script to rename the keys before generating a report.

The built-in adapter of the hillclimb eval report tooling makes that rename unnecessary. An adapter is the component that reads a run directory and produces the state that the renderer turns into `report.html`. The built-in `adapter.load()` is forgiving about on-disk input: in `results.jsonl`, the case id may be spelled `prompt_id`, `id` or `case_id`. Files from either script are therefore acceptable as they are.

The hillclimb v2 schema for `state.json` describes what the adapter produces. It is not a requirement on the files that the adapter reads.